**Our computers are moving to a new organization in a third-party Claude Desktop deployment. Will people have to rebuild their Cowork projects, scheduled tasks and skills by hand?**

Not if the automatic import applies to them. Claude Desktop v2.31226.0 (2026-10-08) extended what the `claudeAiImport.automatic3pImport` setting brought to a computer's new organization. The additions were Cowork artifacts, projects, memory and global instructions, scheduled tasks from both Cowork and Code, uploaded plugins, and saved skills.

It also brought optional plugins that a user had on, provided they came from the organization's plugins directory or from a marketplace served from its gateway's or bootstrap server's own address. A later release widened this to any optional `allowedPluginMarketplaces` entry with the same source in the old and new organization.